**I've rewritten my ticket-routing prompt for the Claude API a dozen times and added guardrails, and our messier tickets still get misrouted. What else is there to try?**

Three further strategies suit complex routing scenarios, and each addresses a different cause:

1. **A taxonomic hierarchy of classifiers.** When you have 20 or more intent categories, arrange them as a tree and classify level by level.
2. **Vector database similarity search.** When tickets vary too much for one prompt to hold enough examples, retrieve the most relevant examples for each incoming ticket.
3. **Explicit handling of expected edge cases.** Add instructions or examples for situations such as indirect requests, dissatisfied customers and tickets that raise several issues.

All three go beyond standard prompt engineering and guardrails, so pick the one that matches the failures in your evaluation.